At month end, a bookkeeper named Oleg asks Claude to forward a supplier's email, PDF invoice included, to his manager. The request is rejected. He tries having Claude prepare it as a draft with the file instead, and that is rejected as well, though plain replies went through all morning.

Oleg is using the write tools of Claude's Microsoft 365 connector, which let Claude send email and manage drafts on a member's behalf once they are enabled. These tools don't support attachments: sending, forwarding, and drafting all reject messages with attachments. He can keep using Claude for messages without files and handle the invoice email himself. Before he asks Claude to mail reminders to a long customer list, a second constraint matters: write tools are also subject to per-user limits on writes, sends, and recipients.